A solo founder keeps reaching his Claude Code limits sooner than he expects. He has added several extras to his setup over the months and cannot tell which of them is responsible.

Claude Code 2.1.149 gave the `/usage` command a per-category breakdown of what drives limits usage:

```
/usage
```

The breakdown covers skills, subagents, plugins and per-MCP-server cost, so each connected MCP server's cost is shown separately.

Suppose that he also wants to report odd behavior from early in a long session, before context compaction condensed the conversation. Version 2.1.149 improved `/feedback` for this case: reports include the conversation that happened before context compaction. The purpose of that change was to make issues from earlier in long sessions easier to triage.